**`metadata` and `display_name` on a vault credential (Claude API, beta)**

`metadata` and `display_name` are two fields in the example response of Retrieve a Credential, the Claude API beta endpoint that fetches one credential from a vault. In the example, `metadata` is an object holding a single key-value pair, and `display_name` is the text `Example credential`:

```json
{
  "metadata": {
    "environment": "production"
  },
  "display_name": "Example credential"
}
```